**Connecting to a token-protected SSE endpoint from the Claude Agent SDK**

Say a remote Model Context Protocol (MCP) server listens at `https://api.example.com/mcp/sse` and expects a bearer token, and you want Claude to use all of its tools. In the TypeScript Claude Agent SDK, you register it as an SSE server:

```typescript
const options = {
  mcpServers: {
    "remote-api": {
      type: "sse",
      url: "https://api.example.com/mcp/sse",
      headers: {
        Authorization: `Bearer ${process.env.API_TOKEN}`
      }
    }
  },
  allowedTools: ["mcp__remote-api__*"]
};
```

Python carries `type`, `url` and `headers` over unchanged. There the dictionary goes in `mcp_servers`, the permission list is `allowed_tools=["mcp__remote-api__*"]`, and the token is read with `os.environ['API_TOKEN']`.